At 3 a.m., a database administrator has three pages about the same failing disk. The replacement arrives in an hour. She wants to fold the duplicates together, explain the wait to colleagues, and set the problem aside until then.

The `pagerduty-api` skill in Anthropic's `claude-tag-plugins` repository lists a PagerDuty endpoint for each step. `PUT /incidents/{id}/merge` merges the incidents named in `source_incidents` into `{id}`:

```
{"source_incidents":[{"id","type":"incident_reference"},...]}
```

`POST /incidents/{id}/notes` adds a status update note and requires a `From:` header. A GET on the same path reads the notes back.

```json
{"note":{"content":"..."}}
```

`POST /incidents/{id}/snooze` also requires `From:`. Its `duration` is in seconds, so one hour is:

```json
{"duration":3600}
```